**Input token capacity on the Claude API: the hourly view and the per-response view**

An input tokens per minute (ITPM) limit can be observed at two time scales, and each suits a different reader.

The slower view is meant for a person planning capacity. On the Claude Console's Usage page (platform.claude.com/spending/api-usage), two rate limit charts accompany the ordinary token and request charts. The one titled **Rate Limit - Input Tokens** covers a given rate limit, for example a single model's. It displays the peak uncached input tokens per minute for every hour, the ITPM limit now in force, and the cache rate, defined as the percentage of input tokens read from the cache. Its companion, **Rate Limit - Output Tokens**, has no cache metric and shows just the hourly peak output tokens per minute and the current output limit. From these charts a planner learns how much headroom remains, when peak use may be occurring, which rate limits are worth requesting, and how to improve caching rates.

The faster view arrives in response headers, where running code can act on it:

- `anthropic-ratelimit-input-tokens-limit`: the input token maximum for any rate limit period.
- `anthropic-ratelimit-input-tokens-remaining`: input tokens left before rate limiting, to the nearest thousand.
- `anthropic-ratelimit-input-tokens-reset`: when the input limit is fully replenished, as an RFC 3339 time.

Priority Tier tokens are reported under different names. `anthropic-priority-input-tokens-limit`, `anthropic-priority-input-tokens-remaining` and `anthropic-priority-input-tokens-reset` follow the same pattern of period maximum, rounded remainder and RFC 3339 replenishment time. A matching trio starts with `anthropic-priority-output-tokens-`. Both sets apply to Priority Tier only.